clearing-house is a component of Bolta for Social Media, a plugin in the Claude marketplace. It reads everything that is waiting for the user's yes in Bolta and returns numbered advice to approve, edit or drop. The advice is checked against three things: the user's voice, their best posts, and what is already scheduled. The plugin's listing says to use clearing-house when 8 or more posts are waiting.